Changing the email mapping in one place in the Google Admin console may leave people still unable to reach their Claude seats, since provisioning and login are set up independently. A common oversight in Claude Enterprise plans and Console organizations that use SCIM provisioning is to correct one side and forget the other. An admin should open the Claude app in Google Admin and check both of its relevant tabs: the SCIM auto-provisioning settings and the SAML attribute mapping.